**Q: Curious beginner here. If I paste an old thinking block into a request for another Claude model, does the API have any idea where it came from?**

Yes, the block carries that information. On the Claude API, the `signature` of a `thinking` block records three things: the model that produced the block, the conversation record, and the previous thinking block.

The recorded model is what makes the model check possible. On replay, the API asks whether the model now reading the block reads blocks from the one that produced it. After that comes the prefix check, which confirms that the conversation before the block is unchanged. As of 2026-09-03, a block that the current model cannot read is dropped from the request, and the request isn't rejected.